**Can I add `diagnostics` only after I spot a prompt cache miss? Surely the Claude API already has my earlier request fingerprinted.**

It does not, unless that earlier request included the `diagnostics` object. In cache diagnostics, the feature that compares consecutive requests to explain prompt cache misses, this object is the opt-in. The API stores a fingerprint (a record of hashes and token-count estimates) only for requests that carry it, and it stores nothing for requests that leave it out. If turn 4 omitted the object, then turn 5 has no stored fingerprint of turn 4 to be compared with. For that reason, send `diagnostics` on every turn, including the first one, where you pass `"previous_message_id": null`.